A bad script at a video streaming startup dropped an add-on from three Slack setups. Putting it back fails with `plugin_not_available`, because an administrator has set it to `not_available`.

With the Claude Tag API (beta, Claude Enterprise only), those setups are Bundles. A removed plugin can be restored through the API only when the organization has no restriction on changes and the plugin still meets the conditions for adding plugins.

Meeting them may mean clearing the plugin's `not_available` settings or its group settings, which can make it available to more members. Work in this order:

1. Write down the current settings.
2. Clear the ones that block the add.
3. Add the plugin to each Bundle with Update Bundle Plugins.
4. Restore the settings once the plugin is back in every Bundle.